An organization that already holds an Anthropic commitment can put it toward a partner product that connects company knowledge, people, decisions and workflows for employees and AI agents. The purchase goes through the Claude Marketplace, and applying a commitment depends on the organization having an existing one. The product sold on these terms is Glean, which includes Glean Assistant and Glean Agents.